"How Anthropic runs large-scale code migrations with Claude Code" is an article that Anthropic published on July 16, 2026. It is a step-by-step guide to running large code migrations, meaning projects that port a production codebase to a new language, with AI agents. The guide lays out the six-step process that Anthropic said it now uses, drawn from its own recent migrations. Its core insight is stated this way: you don't fix the code, you fix the process (loop) that produced the code.